A developer of a campsite-booking assistant keeps one variable holding the number 6 and passes it both when saving new instructions and when starting a guest's conversation. After a colleague's edit, saves start failing while conversations keep working on the older wording.

Claude Managed Agents accepts an optional `version` in two places, and they mean different things. On an agent update (`POST /v1/agents/{id}`) it is an optimistic concurrency check: the request returns 409 unless the number equals the agent's current version, and omitting it applies the update unconditionally. In the agent reference of a session (one stateful interaction with the agent), it picks which version to run, and omitting it selects the latest.

In the Python SDK, the pinning use looks like this:

```python
session = client.beta.sessions.create(
    agent={"type": "agent", "id": agent.id, "version": 6},
    environment_id=environment_id,
)
```

The save needs a freshly read number instead.